Amara, a freelance infrastructure consultant, has pulled a client's full list of automation accounts, retired ones included. She needs to tell the retired accounts apart from the rest and see how old each account is.

Her list comes from the `anthropic_service_accounts` data source in the Anthropic Terraform provider, which is in public beta. In each entry of its `items` list, the attribute to check is `archived_at`: if it is set, that service account is archived. Two more attributes supply the timeline. `created_at` gives when the service account was created, and `updated_at` gives when it was last updated. All three are read-only Strings.

```hcl
data "anthropic_service_accounts" "all" {
  include_archived = true
}

output "timeline" {
  value = [for sa in data.anthropic_service_accounts.all.items : {
    name     = sa.name
    created  = sa.created_at
    updated  = sa.updated_at
    archived = sa.archived_at
  }]
}
```

Since `include_archived` defaults to false, Amara keeps it set to true so that archived accounts appear at all.